**Can it change data, or only look at it?**

Rafael is a data analyst at a subscription meal service. Most days he only pulls numbers from the company's PlanetScale database, but now and then he has to correct a record. He is thinking of connecting Claude to the database and asks a colleague whether such a connection is limited to looking things up.

The PlanetScale connector for Claude covers both kinds of work, and it does so with two separate tools:

```
planetscale_execute_read_query
planetscale_execute_write_query
```

The first runs read queries, which fits Rafael's daily reporting. The second runs write queries, which fits the occasional correction. Because `planetscale_execute_write_query` is in the tool list, he should not regard the connector as read-only. Both tools appear on its Claude marketplace listing, claude.com/marketplace/plugins/planetscale-connector, where "Add to Claude" adds the connector.